Whenever the wording of a veterinary clinic's appointment-reminder assistant changes, its developer appends a date to the assistant's name so she can tell one revision from the next. She also worries that her nightly job, which resends the same settings, will pile up duplicates.

Claude Managed Agents numbers revisions for her. An agent is a persisted object holding a model, system prompt, tools, MCP servers and skills. Each update through `POST /v1/agents/{id}` that changes the agent creates a new immutable version. The version is a sequential integer: it starts at 1 and increments on each update that changes something.

Her nightly job does not inflate the count. An update that changes nothing returns the current version and creates no new one. If the agent is at version 4 and the job resends identical values, the response still reports 4, and the next real edit produces 5.